A deputy general counsel receives an approval request about a clause nobody on the team has seen before. A vague "this might be a problem" would leave him guessing at what he is being asked. When the escalation-flagger skill, in the commercial-legal plugin of Anthropic's claude-for-legal repository, escalates a term it is uncertain about, the draft has to state two things. It flags the specific question the approver needs to decide, and it explains why the skill couldn't confidently place the term inside the playbook's fallback.

The division of labor is put in one sentence: "The approver narrows; the skill does not." An ambiguous or novel term, or one that fits the fallback only through a stretched argument, reaches him with the doubt spelled out, and he resolves it.